A developer at a small sales-coaching company has opened a socket to Zoom and sent the first handshake. A reply came back, but she doesn't know where the meeting audio will come from.

The RTMS lifecycle guide in the partner-built Zoom plugin, part of the anthropics/knowledge-work-plugins repository, covers this step. RTMS streams meeting, webinar or Video SDK session media over two WebSockets, a signaling one and a media one. The signaling socket answers her handshake with `msg_type: 2`. A `status_code` of 0 means success, and that reply holds the media server's address in `msg.media_server.server_urls.all`. Any other status code means the handshake failed.

```javascript
case 2:  // Handshake response
  if (msg.status_code === 0) {
    const mediaUrl = msg.media_server.server_urls.all;
    connectToMediaServer(mediaUrl);
  } else {
    console.error('Handshake failed:', msg.status_code);
  }
  break;
```

She puts this case inside the signaling socket's `message` handler.